**Q: Who can't get Auto in Claude Enterprise?**

There are restrictions at both the member and the organization level. Members on Efficient mode don't have access to Auto, the Claude Enterprise model router that chooses among Claude Haiku 5.5, Sonnet 5.5 and Opus 5.5. At its beta launch on December 14, 2026, Auto was also not yet available for some organizations, including those that use zero data retention, a HIPAA-ready configuration, or customer-managed encryption keys. Where it is available, Auto is opt-in only, so an admin has to turn it on first.